**The average score of a prompt version**

The overall performance metric in a prompt evaluation workflow is the average of the scores a grader assigned to all of Claude's responses. It condenses the results for one prompt version into a single number. In the example from Claude Academy's Claude with Amazon Bedrock course, three responses scored 10, 4 and 9 on a 1-10 scale, and averaging them gave the prompt a score of 7.66.